# Code review: a daily report on Managed Agents sessions

A teammate wants the sessions created on 15 March 2026 that are running or idle, oldest first. The draft calls List Sessions (`GET /v1/sessions`) in the Claude API's Managed Agents beta:

```bash
curl -G https://api.anthropic.com/v1/sessions \
    --data-urlencode 'created_at[gt]=2026-03-15T00:00:00Z' \
    --data-urlencode 'created_at[lte]=2026-03-16T00:00:00Z' \
    --data-urlencode 'statuses[]=running,idle' \
    -H "Authorization: Bearer $ANTHROPIC_API_KEY"
```

**Time bounds.** The four date-time filters differ at the edges: `created_at[gt]` and `created_at[lt]` are exclusive, and `created_at[gte]` and `created_at[lte]` are inclusive. The draft drops a session created exactly at the opening midnight and keeps one created exactly at the closing midnight. Use `gte` and `lt`.

**Statuses.** To match any of several statuses, repeat `statuses[]` once per value. The accepted values are `rescheduling`, `running`, `idle` and `terminated`.

**Sort order.** Results are ordered by `created_at`, and `order` defaults to `desc`, newest first. The report needs `order=asc`.

**Headers.** The endpoint defines `anthropic-version`, `anthropic-beta` (an array of beta names) and `anthropic-workspace-id` as optional. The basic call to `https://api.anthropic.com/v1/sessions` sends `anthropic-version: 2026-10-21`, `anthropic-beta: managed-agents-2026-04-01` and `Authorization: Bearer $ANTHROPIC_API_KEY`. Match it.

The revised request:

```bash
curl -G https://api.anthropic.com/v1/sessions \
    --data-urlencode 'created_at[gte]=2026-03-15T00:00:00Z' \
    --data-urlencode 'created_at[lt]=2026-03-16T00:00:00Z' \
    --data-urlencode 'statuses[]=running' \
    --data-urlencode 'statuses[]=idle' \
    -d order=asc \
    -H 'anthropic-version: 2026-10-21' \
    -H 'anthropic-beta: managed-agents-2026-04-01' \
    -H "Authorization: Bearer $ANTHROPIC_API_KEY"
```